If Claude Code has taken a task in the wrong direction, you can return the code, the conversation, or both to how they stood at a previous point. You can also pick a message and have Claude Code summarize from there. The command for these actions is `/rewind`. Typing `/undo` or `/checkpoint` runs it as well, because both are aliases.